Claude for Financial Services, the solution that includes Claude Enterprise with specialized capabilities for financial analysis, has two routes for pricing and implementation details. An interested organization can contact Anthropic's Sales team, or it can visit the AWS Marketplace. Questions about Claude for Financial Services are directed to the Sales team.